Sandboxes go down before servers when an older self-hosted Claude Managed Agents release is redeployed on Kubernetes. In each environment's namespace (`cma` here), the operator scales down the component in charge of sandboxes with `kubectl -n cma scale deployment cma-dispatcher --replicas=0`, waits until the running pods labeled `anthropic.com/role=dispatcher` are deleted, and runs `kubectl -n cma delete pod -l anthropic.com/role=sandbox`. Next, the server Deployment, found by its label, is scaled to zero:

```bash
server=$(kubectl -n cma-server get deployment -l anthropic.com/role=server -o jsonpath='{.items[*].metadata.name}')
kubectl -n cma-server scale deployment/$server --replicas=0
```